Companies merge, change direction or close, so a fixed list of starter names for a sector can go stale. Acquisitions and new entrants make this happen particularly fast in AI. Two safeguards address the problem: a check on every use that each company remains active and relevant, and a quarterly review of the lists. Both are prescribed by `sector-seeds.md`, the seed company file of the funding-digest skill in the S&P Global plugin.